The ZoomInfo connector for Claude ends its list of 21 tools with five names. Three are search tools: `search_scoops`, `search_news` and `search_intent_signals`. The remaining two are `lookup` and `submit_feedback`. ZoomInfo's Claude marketplace listing says the connector surfaces buying intent signals and executive-change scoops, along with funding events and hiring trends.